**Where does the use-case-triage skill get its idea of "approved" from? Is it just Claude's judgment?**

It comes from your team's configuration. In the ai-governance-legal plugin (GitHub repository anthropics/claude-for-legal), Step 4 of the use-case-triage skill sorts a proposed AI use case into APPROVED, CONDITIONAL or NOT APPROVED. Those three buckets, the definitions of the red lines, and the list of controls required for a CONDITIONAL result are all taken from your practice profile, the file at:

```
~/.claude/plugins/config/claude-for-legal/ai-governance-legal/CLAUDE.md
```

Two sections of that file supply them: `## AI use case triage criteria` and `## Use case registry`. A red line is a category that the company treats as an automatic no.